`invalid_client` is an error that can appear when connecting Claude Code to Asana through the Asana plugin. The README's advice is to double-check the Client ID and re-enter the Client Secret. Re-entering it means removing the server and then running the add command again:

```bash
claude mcp remove asana
claude mcp add --transport http \
  --client-id YOUR_CLIENT_ID --client-secret \
  --callback-port 8080 \
  asana https://mcp.asana.com/v2/mcp
```